**Cowork's debrief draft doesn't read like our team's usual format, and I don't know which parts to double-check. Any fixes?**

Two practices help, one for each problem.

For format, drop an example you like into the working folder, the folder Claude Cowork reads from. An earlier debrief brief that your team thought worked well would do. Cowork matches the example's structure and voice.

For review, ask it to mark uncertainty by adding this line to your prompt:

```
flag anything you're not confident about
```

The flags tell you where to look first when you go through the draft.